A site reliability engineer manages several clusters with different Kubernetes Agent Sandbox releases and maintains a per-cluster note of which API version to configure. She would rather have the version detected.

`cma-dispatcher`, which provisions one sandbox pod per CMA session, does this with `-api-version auto`, which also needs `-claim-mode`. It takes `v1beta1` when the cluster serves both `sandboxes` and `sandboxtemplates` at that version. It takes `v1alpha1` when the cluster serves both there instead. If neither version serves both resources, the dispatcher does not start.

Detection happens a single time, at startup. A dispatcher that settled on `v1alpha1` does not switch by itself when an upgrade stops the cluster serving that version, so her upgrade runbook needs a step that restarts it.